**How long is the Claude Enterprise deployment course, and do I get anything for finishing?**

"Deploying Claude Enterprise with Confidence" on Claude Academy has 14 lessons and takes about 2.5 hours. It includes 1 quiz and offers a completion badge. You also leave with a working document: the course's work-along companion, introduced in Lesson 1 and filled in lesson by lesson, records what you decide and who owns it, and it becomes the rollout plan you keep. The lessons cover the five decisions that shape a Claude Enterprise rollout: Structure & Identity, Access, Governance, Spend, and Visibility.